# Decision Guide: What SEP-2567 Means for Your Role in MCP

SEP-2567 (created 2026-03-11, status Final) removes sessions from the Model Context Protocol (MCP) in favor of explicit state handles, which are server-minted IDs such as `basket_id` that the model passes between tool calls. The work it implies depends on what you build.

**You write a server with the Python SDK.** Its stateless mode, in which no session ID is generated, is enabled with one setting:

```python
stateless_http=True
```

Any state previously tied to the session moves behind handles.

**You maintain an SDK that supports multiple protocol versions.** Keep the code that generates session IDs, since older versions still use it. Make sure it cannot run when negotiation selects the version that SEP-2567 introduces.

**You design stateful tools.** Put effort into names and descriptions. If `create_basket()` returns a `basket_id` that `add_item(basket_id, ...)` consumes, the client and model have to infer that connection from the naming and the tool descriptions. SEP-2567 provides no marker that identifies the value as a state handle.

**You build an agent orchestrator.** Under SEP-2567 there is no declared signal for which values are live state, which leaves names and tool descriptions as the evidence. The proposal notes that a future one could declare handles explicitly. Orchestrators could then pick out live state for compaction, hand-off or cleanup without parsing descriptions. That capability is possible future work, so a design based on SEP-2567 alone cannot depend on it.

For authoritative requirements in any of these roles, the current MCP specification and its changelog take precedence over the accepted proposal.